**Why does the outreach-composer skill care so much about one made-up stat in a cold email? Isn't a little puffery normal in sales copy?**

The outreach-composer skill, part of Anthropic's small-business plugin in the GitHub repository anthropics/knowledge-work-plugins, treats this as a substantive failure. Its gotchas file, a list of mistakes that make an owner stop using the skill, includes "an invented result." The reasoning rests on whose name is on the message. A line like "We helped a similar company cut costs 30%" is sent by the business owner, as the owner, and the owner is the person who will have to defend it on the call. If the claim is untrue, the file says, "that is a real problem, not a stylistic one."